Some tasks are better handed to an assistant that works in a separate context window under its own instructions and then reports back to Claude. A Claude Code plugin supplies one through a Markdown file. At the top, frontmatter fields such as `name`, `description` and `model: sonnet` identify the assistant and state when it should be used. The text below the frontmatter becomes its system prompt. This component is a subagent, and each file placed under the plugin's `agents/` folder defines exactly one.